# Which built-in commands Claude can reach as skills

Whether Claude can run a built-in Claude Code command by the same route it uses for skills depends on the command. It can't do so with `/compact`, which is one of the built-in commands left out. A few others are included, such as `/security-review` and `/init`. The route in question is the Skill tool, which Claude calls when it invokes a skill.